**Why didn't the second call reuse the first one's prompt?**

Jonas runs a recipe chatbot. Follow-up turns aren't reusing the cached start of the conversation, and he has been comparing request bodies in a text editor to spot the change.

The beta Messages API can make that comparison. When a request supplies `diagnostics.previous_message_id` to identify an earlier request, the response's `diagnostics.cache_miss_reason` explains why the prompt cache could not fully reuse that request's prefix, meaning the opening part of its prompt.

Sometimes Jonas gets this back:

```json
"diagnostics": {"cache_miss_reason": null}
```

A `null` reason inside a `diagnostics` object is not an all-clear. It means the diagnosis is still pending: the comparison runs in the background, and the response was serialized before it finished. Jonas logs these as "pending" and keeps them apart from responses where `diagnostics` itself is `null`.